**How Anthropic considers a privacy rights request**

A privacy rights request about personal data included in a Claude response is considered by Anthropic on its specific circumstances. Anthropic carries out that consideration in accordance with local legal requirements. Supplying relevant detail, such as the prompt used or screenshots of the response, helps with the assessment. The approach is set out in Anthropic's guidance for consumer products such as Claude Free, Pro and Max.